The person who administers a startup's Anthropic organization creates a workspace for each new team, and she edits her build system's sign-in rule by hand every time. She also loses track of where it is active.

The Claude API's beta Update Federation Rule endpoint (`POST /v1/organizations/federation_rules/{federation_rule_id}`, called with an `org:admin` OAuth token, never an Admin API key) returns three fields that show where the rule is enabled: the boolean `applies_to_all_workspaces`, the single string `workspace_id`, and the string array `workspace_ids`.

```json
{ "applies_to_all_workspaces": true }
```

Sending this body enables the rule in every workspace, including later ones. For rules enabled through `applies_to_all_workspaces` or `workspace_ids`, the target service account must belong to the workspace; rules with only the legacy `workspace_id` binding do not enforce this. Setting `false` returns 400 if no workspace would remain. Setting `workspace_id` returns 400 when several workspaces are enabled; the `/federation_rules/{federation_rule_id}/workspaces` sub-resource handles that case.